If a request to the Claude API carries the beta value `dreaming-2026-04-21` along with `managed-agents-2026-04-01`, it is set up for memory curation in Claude Managed Agents. That capability has research preview status, and developers ask for access by filling in the form at https://claude.com/form/claude-managed-agents. Its name is Dreams, and it lets Claude review earlier sessions to reorganize an agent's memory store.